Mariam Cruz is building a chat client and wants tool servers to show small interactive panels inside the conversation. She has started by watching how another app behaves and guessing at the messages it exchanges.

What she wants is MCP Apps (`io.modelcontextprotocol/ui`), the official Model Context Protocol extension for interactive HTML interfaces rendered inline in the conversation. Guessing is unnecessary, because the first step in adding extension support to an MCP client is to review the extension's specification. Two example locations are the `ext-apps` repository at github.com/modelcontextprotocol/ext-apps and the `ext-auth` repository at github.com/modelcontextprotocol/ext-auth. Once Mariam has read the specification, she declares support, reads the server's declared extensions, implements the protocol requirements, and submits a pull request to the MCP Extension Support Matrix.